The "Import your Skilljar progress" banner in Claude Academy does not come back after a learner has imported their history from anthropic.skilljar.com, Anthropic's old course site. A missing banner can therefore simply mean the import already happened. In that case the imported courses are listed on Your learning in Claude Academy.